**`medium: Memory` for the shared token volume**

`medium: Memory` makes a Kubernetes `emptyDir` volume memory-backed. It is the setting to use for the volume that a spiffe-helper sidecar shares with an application calling the Claude API through SPIRE federation. The file stored there is a JWT-SVID, a signed JWT workload identity that works as a bearer credential, and a memory-backed volume means it never reaches the node's disk. Mount the volume at `/var/run/secrets/anthropic.com` in both containers. The SPIRE Agent socket is a separate mount, brought from the host into the sidecar.